The connector's write tools remain the path by which Claude saves a file to SharePoint or OneDrive. What has changed is where the file's contents can come from: the Claude app can now provide them, which spares Claude from writing them all out and lets a save finish sooner. Anthropic's Claude changelog calls this arrangement, with the write tools still handling each save, faster file saving.